`platform_file_uploaded` is the activity that the Claude Compliance API logs when a file is uploaded via `POST /v1/files`. `GET /v1/compliance/activities` returns it as a `PlatformFileUploaded` object. The `file_id` string is the tagged ID of the uploaded file. A second identifier, `session_id`, holds the tagged session ID; it is optional, can be null, and applies to agent-api only.